**I want Claude silent in one Slack channel. Should I remove the channel from Claude Tag?**

I'm new to this. We manage Claude Tag through Terraform, and removing the channel looks like the surest off switch.

**Answer:** Removal is not a reliable off switch. Once removed from Claude Tag, a channel inherits whether Claude is on, so Claude can come back there. Keep the resource and set `enabled = false` in its `settings`:

```hcl
resource "anthropic_beta_claude_tag_slack_channel" "incidents" {
  slack = {
    workspace_id = "T01ABCD2EFG"
    channel_id   = "C0123456789"
  }

  settings = {
    enabled = false
  }
}
```

Leave your other settings in the block, because Terraform clears omitted ones, except the channel's reply mode. Then run `terraform apply`. The Claude Tag API is in beta and available only to Claude Enterprise organizations.